The release checklist for a choir rehearsal planner's connector covers tokens, redirects and error cases, and every item was ticked off on a laptop with the browser maximized.

One check is missing. With signing in with Claude, the beta service that lets new users register while adding a connector in Claude, the pages from the connector's authorization server might open in a small browser window or in a phone's browser. Developers should check that they work at that size. For the planner, that means viewing each page in the flow at a small size: the login page with its Claude button, the optional Continue with Claude page, any sign-up steps for new singers, and the permission screen, which shows the client's name, the host of its `redirect_uri` and the account's email address.